**One of our Claude Tag Bundles is attached in lots of places. Will a plain `for` loop in Python stop at the first page of results?**

No, the Python SDK fetches further pages as the loop needs them. A Bundle is a named set of access such as connectors and repositories, and its targets are its attachments to channels and workspaces. Pass the Bundle's `capp_` ID and iterate:

```python
client = anthropic.Anthropic()

targets = client.beta.organization.claude_tag.bundles.targets.list(
    "capp_011CZkZjLP1cWxj5EtMmdgbq"
)

for target in targets:
    print(f"{target.id}: {target.type}")
```

Each line shows a `btgt_` ID with a type such as `slack_channel` or `slack_workspace`. Targets don't show all of Claude's access. The Claude Tag API is a beta for Claude Enterprise organizations and needs an Enterprise Admin API key in `ANTHROPIC_API_KEY`.